**Q: I maintain a config file mapping platforms to the models allowed for task budgets. Do Google Cloud and Anthropic-hosted Foundry need separate entries?**

One entry can serve three platforms. Claude Models on Google Cloud (Anthropic managed), Claude Models on Google Cloud (Google managed) and Microsoft Foundry (hosted on Anthropic) share a single 14-model list for task budgets, the beta Messages API feature that gives Claude an advisory token budget.

That list is Claude Fable 5.2, 5.1 and 5; Claude Mythos 5.2, 5.1 and 5; Claude Opus 5.6, 5.5, 5, 4.8 and 4.7; Claude Sonnet 5.6 and 5.5; and Claude Haiku 5.5. It equals the 15-model Claude API list minus Claude Mythos Preview. Give Microsoft Foundry hosted on Azure its own entry, because it lists only six models.